Time at limit, shown on the Claude Enterprise Usage page (Organization settings > Usage), works as a check on whether spend limits fit the way people actually work. A rising figure means that members are getting blocked mid-task. Admins can respond without leaving the page, in one of two ways: raise a default limit, or increase the limits of the specific members who reached theirs.